**Classic projects and Claude Code**

Classic projects are the workspaces that group related tasks with their own files, context, instructions, and memory, and they work the same way in Claude Cowork and in Claude. They aren't available in Claude Code. The new version of projects, which is in beta, does work in Claude Code, but only where it's turned on.